**Which environment type makes it safe to hand my agent an Anthropic key?**

*I'd like my Claude Managed Agents agent to hold a Claude API access token. I can lock the sandbox down with `limited` networking, or self-host it if that's better.*

None of them. An environment in Claude Managed Agents (beta) is the sandbox configuration where the agent runs, and the rule covers any environment: do not give the agent an API key or an access token for the Claude API. Choosing `limited` networking doesn't lift the rule, and neither does running the sandbox on your own infrastructure.

Both kinds of credential are included, so swapping a key for a token changes nothing. Putting the credential in a vault is no exception either. A vaulted Claude API key or token is still one the agent should not be given.